**Letter to a colleague building a first eval for a Claude app**

You asked how large the input set should be and how to get it past the app's owner. Those turn out to be one question.

An eval runs the app over a set of inputs and grades each output. For a first version, pick between fifteen and a hundred inputs. With ten cases, a single flaky one is a tenth of the pass-rate, and the score jumps around for no good reason. Go well beyond a hundred and the owner stops reading before the end. You can add cases later, so there is no need to cover everything on day one.

The reading matters because the owner's approval of the inputs is the reason they will trust the number you eventually report. Don't continue until they have looked and said yes. Without that, you will have a script that runs and a result that nobody acts on.

Sometimes you inherit several hundred cases. Ask the owner to read a stratified sample, meaning some cases drawn from each kind of input, and rely on programmatic checks for the remainder.

Put the cases where they will really be read. If the owner already looks at prompts and transcripts in a viewer, a notebook or a markdown convention of their own, use that first. Otherwise, the `/claude-api build-eval` workflow defaults to a markdown file. When the cases are already in the eval's results row shape, you can run the workflow's report builder on them and hand over `report.html`.

One exception applies to the size range. If the owner plans to hill-climb (improve the app over repeated rounds against this eval), also size the set against the change they hope to detect.